At a company running a Claude coding assistant, a developer is documenting how her team's replies to safety cases are handled in S3. She asks whether the role that reads those replies could also alter or remove them.

It can't. In Enterprise Frontier Safeguards customer-owned storage on Amazon S3 (beta, using a bucket in your own account), this is the `review` IAM role. Its access by prefix is:

- `review-cases/`: writes, reads, and lists Safety Cases.
- `review-summaries/` and `review-notices/`: writes summaries and Safety Notices.
- `review-responses/`: reads and lists your team's responses.

The role can permanently delete cases, summaries, and Safety Notices. Writing, changing, or deleting a response is outside its permissions, and so is reading a Transcript. On the bucket's KMS key it has `kms:GenerateDataKey` and `kms:Decrypt`. Her document can list responses as read-only for this role.